**Pointing Claude at particular numbers in a table image**

"What's the difference between these two numbers?" names no row or column, yet Claude answered it for a table image. It picked North America's net sales for the twelve months ended December 31, 2023 ($352,828) and December 31, 2022 ($315,880), then computed $36,948. The example comes from the Claude Cookbook notebook "Best practices for using vision with Claude" (May 8, 2024), where the model is set to `claude-opus-5-5`. It illustrates a form of visual prompting, which is prompting within the image: highlighting specific parts and asking about them.